# How to keep work when a self-hosted Claude Code session resumes

Claude Code self-hosted environments are in public beta on Team and Enterprise plans. When one of their sessions resumes on a fresh runner, that runner clones the repository again from the starting branch, and unpushed work disappears. These steps preserve as much as possible.

1. **Lock down the branches first.** Limit who can push to `claude/*` refs on the source remote. A resuming runner fetches the previously pushed branch without checking who pushed it. Behind a self-hosted Agent Proxy, review the Git and GitHub limits that apply there as well.

2. **Check the host's git credentials.** The push in the next step uses the runner host's own git credentials, and using Anthropic-managed git on the runner doesn't change that.

3. **Set `--push-outcome-on-release` on every runner in the environment.** Before releasing a session, a runner with the flag makes a best-effort push of the session's outcome branches, and the resumed session starts from those commits. Any runner without the flag resumes from the starting branch.

4. **Cover what the flag misses.**
   - Uncommitted changes are still lost, so prompt sessions to push their work.
   - Repositories checked out through a `checkout` lifecycle hook aren't pushed. Snapshot them from the `post-session` hook.
   - When someone archives or deletes a session, or releases its runner from the session's menu, the flag's push can't be counted on. Have a `post-session` hook push `HEAD` to a rescue branch.

5. **Make the rescue push unconditional.** A hook that pushes only after making a snapshot commit skips sessions whose work is fully committed. Write yours to push even when nothing is uncommitted.